**`requires_action`: the idle that doesn't end a turn**

`requires_action` is the one `stop_reason.type` on a `session.status_idle` event at which a Claude Managed Agents client with async tools keeps reading. Any other idle finishes the turn, as does `session.status_terminated`. A Python client that replays history would also meet idles left by earlier turns, so it adds their IDs to its `seen` set of handled events before it sends the new `user.message`.

```python
for event in client.beta.sessions.events.list(session.id, types=["session.status_idle"]):
    seen.add(event.id)
client.beta.sessions.events.send(session.id, events=[message])

# later, in the event handler (True means the turn is over)
if event.type == "session.status_idle":
    return event.stop_reason.type != "requires_action"
return event.type == "session.status_terminated"
```